Alerts about a change in the status, chart or platform of an Indian Railways PNR come from tracking that PNR with RailCore. A passenger may also want to see which trips they currently track, or to end the tracking of one. In the RailCore plugin for Claude, all three jobs belong to the skill named `track-my-trip`.